"I threw that brainstorm away last week, so why is it still in the idea tracker?" a designer at a board-game publisher asks. The tracker shows an entry for her conversation with nothing inside. Its developer had assumed that removed conversations would fail to load.

The tracker reads chats through the Claude Compliance API, where two kinds of deletion look different. A chat that a user deletes in claude.ai does not return 404. It stays readable, with `deleted_at` populated and without its message content. A chat that was hard-deleted, by a Compliance API call or by expiry under the organization's retention policy, returns 404 `not_found_error`:

```text
Chat conversation not found: 'claude_chat_01H5CWunD7RpVJ5bHa8RCkja'
```

To hide user-deleted chats, the tracker should test `deleted_at` on successful reads. The 404 can also mean that the chat belongs to an organization the key cannot read.